**inventory-planner (Small Business plugin)**

inventory-planner is a skill in Anthropic's Small Business plugin, which is published in the anthropics/knowledge-work-plugins GitHub repository. It decides what a business should reorder, and when, based on what is actually selling. For each item it computes sales velocity (units sold per day) over 7-day and 28-day windows, projects a conservative stockout date, and sizes a 60-day reorder quantity. It then drafts the purchase orders and vendor emails to cover that quantity. Nothing is ordered and no vendor is emailed until the owner approves.